`call.ID`, the identifier on a `BetaManagedAgentsAgentCustomToolUseEvent`, is what a C# client for Claude Managed Agents (beta) records before starting a custom tool, meaning a tool that the client's own code runs. The tool's output is recorded too, before it is sent. Both records belong in storage that outlives the client. The reason is that a call whose result failed to send looks, in the session history, like a call that is waiting, and reconnect logic could start it twice. Put this bookkeeping in place before adding reconnects.